**Q: Claude Code suggests prompts, which I like, but the key that accepts them clashes with my habits. Can I remap it?**

You can from Claude Code 2.1.359, released January 5, 2027. That version added the action `promptSuggestion:accept` to `keybindings.json`, the file for Claude Code's key bindings. The action changes the key that accepts a suggested prompt.

Two identifiers matter, and both must be written exactly. The action is `promptSuggestion:accept`, with a lowercase first letter. Its context is `PromptSuggestion`, with a capital first letter. Bind the key that you prefer to that action in that context. Versions before 2.1.359 predate the action, so check `claude --version` if the binding has no effect.